**Q: How much access does a federated token get compared with a normal workspace API key?**

By default, the same. In Workload Identity Federation for the Claude API, the federation rule (which maps a provider's JWT to a service account) sets the OAuth `scope` on the token it mints. The default scope is `workspace:developer`, and it grants the access that a workspace API key has. Some products fix the scope when you create a rule through their own flow. The MCP tunnels create-tunnel modal is one case: rules created there are scoped to `workspace:manage_tunnels`.